How will Claude know when to use the inspection checklist? Priya, who manages rental properties, asked herself this after writing her checklist as a custom skill, a folder with a `SKILL.md` file of instructions. Her draft summed it up in two words: "property help."

The answer lies in the required `description` field of the `SKILL.md` frontmatter, the YAML block that opens the file. Claude reads the description to decide when to load the skill, so it should state both what the skill does and when to use it. It can hold up to 1,024 characters, the limit in the Agent Skills specification. Priya rewrites hers to cover both parts:

```markdown
---
name: move-out-inspection
description: Turn inspection notes into a room-by-room move-out report. Use when a tenant is leaving or when inspection notes need writing up.
---
```